# Worked example: fetching a code review prompt over MCP

This exchange follows Model Context Protocol (MCP) version 2026-07-28. A client named `ExampleClient` wants a server's code review prompt filled in with a short Python function.

**Step 1: ask what exists.** The client sends `prompts/list`. Its `params` object holds only `_meta`, with the protocol version, the client's name and version, and an empty capabilities object.

```json
{
  "jsonrpc": "2.0",
  "id": "list-prompts-example",
  "method": "prompts/list",
  "params": {
    "_meta": {
      "io.modelcontextprotocol/protocolVersion": "2026-07-28",
      "io.modelcontextprotocol/clientInfo": { "name": "ExampleClient", "version": "1.0.0" },
      "io.modelcontextprotocol/clientCapabilities": {}
    }
  }
}
```

**Step 2: get one prompt.** Suppose the list includes `code_review`, which takes an argument called `code`. The client sends `prompts/get` with the same `_meta`, the prompt's `name`, and `arguments`.

```json
{
  "jsonrpc": "2.0",
  "id": "get-prompt-example",
  "method": "prompts/get",
  "params": {
    "_meta": {
      "io.modelcontextprotocol/protocolVersion": "2026-07-28",
      "io.modelcontextprotocol/clientInfo": { "name": "ExampleClient", "version": "1.0.0" },
      "io.modelcontextprotocol/clientCapabilities": {}
    },
    "name": "code_review",
    "arguments": { "code": "def hello():\n    print('world')" }
  }
}
```

The `arguments` map is optional and supplies the values used for templating the prompt. Its type is `{ [key: string]: string }`, so each value is a string. The two-line function travels as one string with `\n` marking the line break.

**Step 3: read the result.** The `result` member of the server's response holds this `GetPromptResult`:

```json
{
  "resultType": "complete",
  "description": "Code review prompt",
  "messages": [
    {
      "role": "user",
      "content": {
        "type": "text",
        "text": "Please review this Python code:\ndef hello():\n    print('world')"
      }
    }
  ]
}
```

The value sent as `code` now appears inside the text of a single `user` message, after the words "Please review this Python code:". The `resultType` of `"complete"` tells the client how to parse the object, and `description` labels the prompt as "Code review prompt".